**Reading and proposing in the Mojo — Pocket Capture connector: a comparison**

The Mojo — Pocket Capture connector, found in the Claude marketplace, lets users talk in plain language to their leads, their funnel and their capture setup. Its listing describes two modes of work, each with its own limit.

*Reading.* The connector is "read by default," and the listing states that every tool touching data is read-only. The listing also bounds what it can see: only the user's own captured leads and setup, and never anything else.

*Proposing.* The connector can suggest new capture forms and new capture points. According to the listing, it never creates anything on its own. A proposal arrives in Pocket Capture as a draft, the user reviews and approves it, and nothing goes live until the user says so.

The two limits cover different things. The limit on reading governs existing data: the connector looks at it without changing it, and looks only at what belongs to the user. The limit on proposing governs new material: it stays a draft pending a human decision.

Both modes draw on one set of 16 tools:

- `capture_point_stats`
- `capture_velocity`
- `create_draft`
- `data_quality`
- `get_creation_contract`
- `get_draft`
- `get_lead`
- `list_capture_points`
- `list_drafts`
- `list_forms`
- `list_tasks`
- `plan_for_goal`
- `search_leads`
- `setup_health`
- `unused_capabilities`
- `who_to_follow_up`

Three of these carry "draft" in their names: `create_draft`, `get_draft` and `list_drafts`.